Kofi maintains an internal assistant for a hotel group. It has to handle bookings, maintenance, and staffing questions, and he worries that loading all of those instructions at once will swamp it. Splitting it into specialist agents seems like the only way out.

Anthropic's October 22, 2026 article "Building agents: When to fold subagents into your main agent loop" offers progressive disclosure instead. Context is disclosed progressively via skills, and tools via tool search: the agent sees short descriptions of the skills and tools, and they are fully loaded only when needed. Anthropic says this can often be more effective than an orchestrator-subagent design, in which a coordinator directs specialist agents, though it calls that design reasonable. The technique prevents context bloat because a single agent can cover many tasks without one long system prompt, which removes the main reason teams previously split work across subagents.